**Q: I run IT, not engineering, and I've been asked to get Claude Code out to the whole company. All the learning material I've seen looks aimed at individual developers. Is there anything for people in my role?**

There is. The Claude Code page on Claude Academy has an entry labeled "For admins and IT", meant for people deploying Claude Code across an organization. It points to guides on three topics: setup, governance, and rollout. Claude Code is Anthropic's agentic coding tool for building software with Claude, and these guides address deploying it at the level of the organization. They are listed separately from the starting material, such as the Claude Code 101 course.